**`client.beta.organization.spend_limits` (Anthropic Python SDK, beta)**

`client.beta.organization.spend_limits` manages organization spend limits in the Anthropic Python SDK through four beta methods. `set(**params)` sends POST /v1/organizations/spend_limits and `retrieve(spend_limit_id)` sends GET /v1/organizations/spend_limits/{spend_limit_id}; both return `BetaSpendLimit`. `list(**params)` sends GET /v1/organizations/spend_limits and returns `SyncPageCursor[BetaSpendLimit]`. `delete(spend_limit_id)` sends DELETE /v1/organizations/spend_limits/{spend_limit_id} and returns `SpendLimitDeleteResponse`. The resource has no `create` or `update` method.

```python
client.beta.organization.spend_limits.set(**params)
client.beta.organization.spend_limits.retrieve(spend_limit_id)
client.beta.organization.spend_limits.list(**params)
client.beta.organization.spend_limits.delete(spend_limit_id)
```